Midway through drafting for one client, Arjun takes a call from another and decides to set up that second file straight away. He does not want to lose his place in the first job.

He will keep it. In the privacy-legal plugin of Anthropic's claude-for-legal repository, the `new` subcommand of the matter-workspace skill creates a matter, meaning a separate folder for one client or engagement. After the intake interview it writes `matter.md` from a template, seeds `history.md` with a single "Opened" entry and creates an empty `notes.md`.

The skill then tells Claude not to auto-switch to the new matter. Claude is to ask whether the user wants to switch now, offering this command with the new matter's slug, its short name:

```
/privacy-legal:matter-workspace switch <slug>
```

Unless Arjun chooses to switch, his first client's matter stays active.